**Q: New to all this. Continue requests on a message thread drop `system` and `tools`, so do I also drop the top-level `cache_control` after the first request?**

Keep sending it. Message threads (a Messages API beta, header `message-threads-2026-08-12` on every request) cache nothing for you. To cache each turn, put a top-level `cache_control` on the create request and on every continue request. It is a fixed field of the thread, and fixed fields must stay the same or you get a 400 `thread_fingerprint_mismatch`.

The API applies the top-level `cache_control` to the last cacheable block of each request's `messages`. Caching begins only when the full conversation, counted together with `system` and `tools`, reaches the minimum cacheable length, so the early turns of a short conversation may not be cached.